Marisol runs a small wedding-planning business and has asked an AI agent to book something on a vendor's website while she is out at venues. The site wants her login, and she wonders how she is supposed to supply it.

With Claude Duet, Anthropic's agent that works across a user's accounts on a cloud-based computer, she has two routes when a site asks for a password. She can type it into a sign-in form inside the Claude app, or she can let 1Password handle the login.

The 1Password route has three steps. Claude Duet asks for a credential, Marisol approves that request in 1Password, and the credential goes to the browser. It gets there without passing through the model.